**Setting up Claude Cowork to turn threads into decision log entries. How does it get at my tools?**

Through connectors. A connector links Claude to one of your systems, and for the thread-to-decision workflow in Claude Cowork you add one for each tool you want Claude to use. If decisions happen in both a chat tool and email and you want Claude to work with both, that means a connector for each. The step is worth doing because Claude is more powerful when it works directly with your systems. Permissions and access stay under your control.